# Design note: what a label-only Inference hooks setup sends and stops

**Scope.** Inference hooks (Claude Enterprise only) ask an AI security server for allow or deny verdicts. This note describes a setup that judges uploads through file checks, which are in beta, using only Microsoft Purview sensitivity labels, also called MIP labels.

**File frames.** Turn on **Check files** and leave **Send file content** at its default of off. The file frame, the message sent for each covered upload, then contains no bytes or text from the file, and labels alone can drive the verdict. Label reading is unaffected: Anthropic extracts labels from the bytes of PDF, PowerPoint, Excel, and Word files in either position of that switch.

**Prompt frames.** File text has a second route to the server, controlled by **Check prompts and tool calls**:

| Switch position | Text extracted from an allowed file | Prompts, tool calls, and app-inserted message text |
| --- | --- | --- |
| On (default) | Can appear in a prompt frame | Prompts are sent, and tool calls too with **Validate tool calls** on |
| Off | Not sent | None sent, so none checked |

Keeping file text away from the server therefore means giving up inspection of those other inputs. The server should still answer prompts, because **Test connection** and the circuit breaker's recovery checks send only a prompt.

**Limits.** A label is text stored in the file. Whoever can edit the file can rewrite or remove it, so this design catches accidental uploads and doesn't stop a member who intends to bypass it. The absence of a found label must not be the sole reason to allow a file. The rule should be tested against files labeled by the organization before anyone relies on it.